A data analyst maintains a small report on his company's MCP tunnels. His code fetches a tunnel's certificates, archived ones too, and then trims the array by hand. He would prefer to tell the server how many entries to send at most.

The report calls List Tunnel Certificates, the Admin API beta endpoint that is now deprecated, and it has a parameter for this. The optional `limit` query parameter caps the number of certificates returned. Without it the cap is 20, and the accepted range runs from 1 to 1000. To allow up to 50 entries including archived ones:

```
GET /v1/organizations/tunnels/{tunnel_id}/certificates?include_archived=true&limit=50
```

His existing report can use this during the migration window with the `mcp-tunnels-2026-05-19` header and `org:manage_tunnels` scope. The endpoint will be removed after that, superseded by `/v1/tunnels` on the Claude API.